How far a Claude Managed Agents sandbox can reach over the network comes down to one of two settings on its environment. The narrow setting confines the web tools (`web_search`, `web_fetch`) to a list of hosts, and any host added for those tools becomes reachable from the sandbox too; this is `limited` networking with `allowed_hosts`. The wide setting removes the list and opens outbound traffic for the entire sandbox, so a secret or sensitive file should not be stored there; this is `unrestricted` networking, which should be offered to the user with that caution and never picked on their behalf.